**Confusion-matrix metrics in an eval**

Confusion-matrix metrics break a score down by which kinds of case an app gets right and wrong. Precision is the share of flagged cases that are truly positive, recall is the share of positives that get flagged, and specificity is the share of negatives correctly left unflagged. For an eval of a Claude-powered app whose input set contains both positives and negatives, report these three rather than accuracy alone.